`Claude in Chrome wants to` is the opening text of the permission dialog that Claude Code can show before a browser action. It comes up in sessions connected to the Claude in Chrome extension. Approving it lets Claude go ahead with the browser task. The dialog also includes an option to allow all actions on that site for the session.